An engineer at a game studio maintains an inventory of everything deployed in the build cluster. After connecting Claude to the studio's asset tracker, he notices three version numbers that do not match, `3.0.0`, `v1.0.0` and `v0.4.9`, and suspects a botched install.

Those numbers belong together. Release 3.0.0 of the MCP tunnel stack in Claude Enterprise has three components, each with its own version:

| Component | Name | Version |
| --- | --- | --- |
| Helm chart | `tunnel` | `3.0.0` |
| Proxy image | `tunnel-gateway` | `v1.0.0` |
| Tunnel client image | `tunnel-client` | `v0.4.9` |

The release is listed under the chart version, which is why only `tunnel` carries the number 3.0.0. His inventory needs three entries: the chart, the proxy image at `v1.0.0` and the tunnel client image at `v0.4.9`.